**When the authorization server insists on a client**

Some authorization servers require a registered client. For a self-hosted Claude Managed Agents deployment sending workload authorization grants, that client gets an ID different from the deployment's issuer URL and is limited to the JWT bearer grant type. No `jti` is accepted twice. Expect assertions addressed in `aud` to the authorization server's issuer URL, with `exp` set 150 seconds past `iat`. The registration uses the deployment's key set with `private_key_jwt`.